Sam is turning Anthropic's AskUserQuestion HTML previews demo, a TypeScript app on the Claude Agent SDK, into a podcast-branding helper. Testers want to say that their show is both playful and retro, but the first card they click is submitted as the whole answer.

The restriction comes from the demo, which sends back one label per pick. The `AskUserQuestion` tool, which Claude uses to ask clarifying questions, does support several choices through `multiSelect: true`, set per question.

Three changes add it to the demo. Sam modifies the `pick()` function so that it accumulates labels instead of sending one, adds a "Done" button so the user can finish choosing, and joins the collected labels with `", "` in the answer value. A tester who picks cards labeled Playful and Retro then produces the answer `Playful, Retro`.